The Zoom plugin's `meeting-sdk/linux` skill lists four ways for a bot built on the Zoom Meeting SDK for Linux to gain raw recording permission, which it needs before reading raw audio or video. The bot can be host or co-host. The host can grant it recording permission. It can use the `recording_token` parameter, with a token obtained through the Zoom REST API operation `meetingLocalRecordingJoinToken`. Or it can supply `app_privilege_token`, which holds an OBF token, when it joins.

```cpp
params.app_privilege_token = obf_token.c_str();
```